**Q: Somebody pasted a digest starting with `c146ff0f` into our wiki as the tunnel client for Claude Enterprise MCP tunnel 3.0.0. It doesn't match what I have. What's the correct value?**

The wiki has the wrong image. In release 3.0.0 of the Claude Enterprise MCP tunnel stack, dated December 15, 2026, the tunnel client image was `tunnel-client` `v0.4.9`, and its digest was:

```text
sha256:c2c8d7e0b49f5cd892d76e9912d87a7c543d929425637d7d2fa7a57d1444f94b
```

The digest that begins with `c146ff0f` belonged to the other image in that release, the proxy image `tunnel-gateway` `v1.0.0`. Both values start with the letter `c`, which makes them easy to swap. When you fix the wiki entry, copy the full digest and write the image name and version next to it.